Desktop Steward is a plugin listed in the Claude marketplace. It lets Claude work with a user's files by way of the Desktop Steward app, which runs on the user's own computer. The listing states that the plugin "Works with the free Desktop Steward app," so the plugin and the app are used as a pair. The plugin's page, which carries an "Add to Claude" link, is at claude.com/marketplace/plugins/desktop-steward.